**An approval left overnight: what accrues?**

Suppose an approval request in a Claude Managed Agents session with async tools goes unanswered until morning. If all other work has finished and the session has gone idle, the pending call adds no runtime. The picture differs when the thing being waited for is a script or a server-run call: the agent may be inactive, but the wait counts. The deciding factor is the status, because runtime accrues whenever the session is `running`.